**Our log shows the Bedrock credential resolved, so surely the self-hosted Claude Managed Agents server can see every model? Agents on a newer model still get rejected with `model is not supported`.**

This is the line you mean:

```text
level=INFO msg="upstream credential resolved" provider=bedrock
```

It says only that the server found a credential for the provider. With the `bedrock` provider, the server finds a model newer than its release in Amazon Bedrock's model list, and saving an agent fails if the model hasn't been found. To see whether the server can read that list, check two things: the list permissions, and the `inference.list_models` setting. Restart your servers if you change a setting.

If the list is readable, Bedrock may list the model under another ID, which you fix by mapping the model ID.